`max_tokens()` sets the output limit on request params in the Claude API Rust SDK. For a streaming request, it is called before the params are passed to `create_stream(params)`, and its result is rebound to `params`. The example uses 64000, a value above 21,333, the point beyond which requests should be streamed because `create()` fails before sending with the default timeout.

```rust
let params = params.max_tokens(64000);
let mut stream = client.messages().create_stream(params).accumulate().await?;
```